**Worked example: fixing a failing test with Claude Code**

Priya has a project with one failing test, and she asks Claude Code, Anthropic's coding assistant, to help her find the cause. The walkthrough below shows which built-in tool fits each stage of such a job.

**Stage 1: Reproduce the failure.** Priya asks Claude Code to run the test suite. It has terminal access, meaning that it can run commands directly from the conversation, so the test command is issued from the same place where she is describing the problem.

**Stage 2: Locate the code.** The failure points to a date-parsing function. Claude Code's file operation tools can search the project for that function and read the files in which it appears.

**Stage 3: Check how the library is meant to be used.** The function calls a third-party library, and Priya suspects that the call is wrong. Here web access is the relevant tool: Claude Code can search the library's documentation and fetch code examples that show correct usage.

**Stage 4: Make the change.** File operations cover editing as well as searching and reading, so Claude Code can correct the call in the project file itself.

**Stage 5: Confirm.** Priya asks for another test run, which uses terminal access a second time.

| Need | Claude Code capability |
|---|---|
| Run the tests | Terminal access |
| Search, read and edit project files | File operations |
| Look up documentation and examples | Web access |